A dynamic workflow, the Claude Code feature in which Claude writes an orchestration script for a runtime to execute, lets the script decide what runs next. That differs from the other two Claude Agent SDK approaches. With a single agent, Claude chooses the next step turn by turn, and with subagents (workers spawned by a lead agent) Claude also chooses turn by turn. Workflows require Claude Code v2.1.154 or later, which the Python SDK bundles from version 0.2.90.